**`accessToken`, `expiresAt`, `refreshToken`: the rotation payload in Java**

`accessToken`, `expiresAt` and `refreshToken` are the three changed values in Anthropic's Java SDK example of rotating an MCP OAuth credential in a Claude Managed Agents vault (beta; a vault stores MCP server credentials). The values given at creation, namely `mcpServerUrl`, `tokenEndpoint`, `clientId`, `scope` and the client secret, are not repeated.

```java
BetaManagedAgentsMcpOAuthUpdateParams.builder()
    .accessToken("xoxp-new-...")
    .expiresAt(OffsetDateTime.parse("2026-05-15T00:00:00Z"))
    .refresh(BetaManagedAgentsMcpOAuthRefreshUpdateParams.builder()
        .refreshToken("xoxe-1-new-...")
        .build())
    .build();
```